An engineering manager remembers that a decision about a release date was made in some call last week, but not which call or the exact words. Before adding a meeting tool to Claude, he checks whether it offers ways to list meetings and then open one.

Grain, listed in the Claude marketplace, names five tools for listing and retrieving meetings:

```
list_meetings
list_attended_meetings
fetch_meeting
fetch_meeting_notes
fetch_meeting_transcript
```

Two of them are listing tools: `list_meetings` and `list_attended_meetings`. The other three are fetch tools, one named for the meeting itself, one for its notes and one for its transcript. Notes and transcripts are both part of what Grain's listing calls the "AI Meeting Data Layer", the transcripts, notes and enriched context that Claude uses. For exact words, the tool named for the transcript is `fetch_meeting_transcript`.